**Q: Five `thinking_mismatch_allowed` entries on one Claude Fable 5.1 response. Five bugs?**

Possibly just one. Under preserved thinking, a single edit to earlier history invalidates every thinking block that follows it, and each of those blocks gets its own entry in `input_transformations`, the Messages API response array enabled by the beta header `thinking-binding-controls-2026-08-01`. The `reason` on this entry type is always `prefix_binding_mismatch`, so start by looking for a change ahead of the earliest flagged block.

You see this type only while `prefix_mismatch_behavior` is unset. A request that sets the field, to `"drop_block"` or `"error"`, never gets it:

```json
"thinking": {"type": "adaptive", "block_binding": {"prefix_mismatch_behavior": "drop_block"}}
```

The field requires the header, and sending it alone is a 400.